**I've built up a nice Claude Code setup and my teammates want it too. Do they have to recreate every piece by hand?**

They don't have to. Plugins are the Claude Code feature for bundling and sharing feature sets, so you can package extensions together and pass them on as a unit. Claude Code's extensions include things like skills (markdown files of knowledge or workflows) and hooks (actions that run at lifecycle events), and plugins package and distribute such features.

You may meet plugins as a user too: Claude Code's LSP tool, which provides code intelligence from a language server, stays inactive until you install a code intelligence plugin for your language. If you end up with several plugins to share, a marketplace hosts and distributes plugin collections.